Repetitive copying and pasting in Figma was the problem, and an ordinary description of it, with a request for help building a plugin, was the starting input. From that prompt, Claude in Claude Code looked into the best way to build a Figma plugin, evaluated the limitations and began a prototype. Some troubleshooting followed before the plugin worked and was installed. This is how Anthropic growth marketer Austin Lau got his ad-variation plugin, as described in Anthropic's January 2026 article.